**One command for the crash timeline**

Leila supports a remote marketing team and is screen-sharing with a designer whose PowerPoint closed while Claude for M365 was editing slides inside the app. She wants to see the PC's day-by-day history of app failures, but neither of them can remember where Windows keeps it.

The tool is Reliability Monitor, which shows a daily timeline of app crashes and hangs. Leila asks the designer to press Windows+R and run this command:

```text
perfmon /rel
```

The `/rel` option starts Reliability Monitor. With the time the designer reported, Leila can confirm that the crash happened and see how often it repeats. Reliability Monitor is a Windows record, so this step of a Claude for M365 investigation applies only to users on Windows.